Watching `updated_at` will not reveal a change to the monthly spend cap that Anthropic sets for a Claude Console organization. That cap comes from the organization's usage tier, or is a higher cap granted by Anthropic, and both of its timestamps (`created_at` and `updated_at`) are the organization's creation time even when `amount` changes. Among the Claude API's beta spend limit scopes, this read-only cap has the type `usage_tier`. A limit aimed at a single workspace of a Claude Console organization uses a different scope type, `workspace`.